**Financial statements, indicators and quotes in AI tools**

A user who needs company financial data inside an AI app has a named tool for several kinds of it. As-reported statements correspond to `get_as_reported_financial_statements`, financial indicators to `get_company_financial_indicators`, financial reports to `get_company_financial_reports`, business segments to `get_business_segments` and daily quotes to `get_daily_quotes`. A sixth tool in the group is `get_element_value`. The set is provided by the Speeda connector, found in Claude's marketplace at claude.com/marketplace/plugins/speeda.